Novelists using a plot-outlining app ask whether a story should open with a flashback or run chronologically, and the answer takes a long time. The app runs on Claude Opus 4.6, and usage data shows a large number of thinking tokens behind each outline.

In some cases Claude Opus 4.6 thinks extensively, which can inflate thinking tokens and slow responses. There are two remedies. Lowering the `effort` setting reduces overall thinking and token usage. Alternatively, explicit instructions can constrain the reasoning, as this one does:

```text
When you're deciding how to approach a problem, choose an approach and commit to it.
Avoid revisiting decisions unless you encounter new information that directly
contradicts your reasoning. If you're weighing two approaches, pick one and see it
through. You can always course-correct later if the chosen approach fails.
```

The instruction still lets Claude change direction when new information contradicts its reasoning or when the chosen structure fails.